Two people at a conference compare notes on whether they can get Claude at a reduced rate. One is the principal of a private middle school, and the other runs a registered charity outside the United States. Both types of organization are covered by Claude for Nonprofits. Anthropic opens its nonprofit pricing to registered 501(c)(3) organizations and to their international equivalents, so the charity director's question is whether the organization's registration is an equivalent of 501(c)(3) status. K-12 schools are eligible as well, and that holds for public and private schools alike, which covers the principal. Either organization, if it buys up to 150 seats on the Team plan, gets started by completing verification through Goodstack, Anthropic's partner.